A ferry operator's calendar view places a dot on each day that a recurring Cowork job prepared the crew briefing. The job runs daily, but some weeks show a single dot, because the view plots the start time of each cloud conversation.

That start time is `created_at` in the Compliance API remote session list (`GET /v1/compliance/apps/sessions/remote`, Claude Enterprise only, scope `read:compliance_user_data`). It belongs to the session, not to the run. A cloud run of a Cowork scheduled task can start a new session or continue an existing one. When it continues one, `created_at` still shows when the session began, not when the run took place.

The same goes for `scheduled_task_id`, the `trig_`-prefixed ID of the task whose run started the session: a continuing run does not change it. The developer relabels the dots as session starts, since sessions and runs do not match one to one.